**Q: Surely one fallback attempt equals one request for rate limiting? Asking about server-side fallback with fast mode on the Claude API.**

A: There is an exception to that arithmetic. When a server-side fallback attempt is refused at fast speed and then runs at standard speed, it counts as two requests against that model's requests-per-minute limit. Your application sent one call and the fallback list made one attempt, yet the model's limit is charged twice. If ten attempts follow that path within a minute, they use twenty requests of the limit. Allow for this when your requests set `speed: "fast"` and you are estimating how much requests-per-minute room a fallback model needs.